**Q: What's the least code that will dump every chunk of a non-blocking Claude stream to the console in Java?**

With the Anthropic Java SDK, pass `subscribe()` a lambda, which is called with each chunk. Given an `AnthropicClient` named `client` and a `MessageCreateParams` named `params`:

```java
client.async().messages().createStreaming(params).subscribe(chunk -> {
    IO.println(chunk);
});
```

That lambda covers chunks only. To react to an error or to the end of the stream, you need one more piece. Either give `subscribe()` an `AsyncStreamResponse.Handler`, which has an `onComplete` callback, or keep the lambda and call `onCompleteFuture()` on the result of `subscribe()`. If you compile on a JDK earlier than 25, swap `IO.println` for `System.out.println`.